**I'm new to this and curious how companies equip their staff. Did Pendo write all of its employees' Claude skills from scratch?**

No, only some of them are custom. When Anthropic asked how Pendo uses Claude internally, Chief AI Officer Zain Lakhani described an in-house package of skills that the company distributes to its employees. He named finance skills and Excel skills as examples, and said of their origin that there are "some from the public library and some custom." Pendo's package is therefore a mix: the company takes part of it from the public library, builds the rest for itself, and hands the collection out to employees.